Months ago, a school district's network team added its outbound proxy's certificate authority to the containers that connect Claude to the library catalog. A colleague now plans to upgrade by swapping in the freshly published containers and moving on.

That plan skips a step in the MCP tunnel upgrade for Claude Enterprise. When a forward proxy's CA was added to the tunnel images, the upgrade requires rebuilding those images on the new release and pinning the new digests.

The rebuild is the second step: it follows verification of the release and precedes preparing it. The rebuilt digests then carry forward. With Helm, each `image` in the rendered chart must have a digest that was verified or built for this release. With Docker Compose, an image pinned during the rebuild stays as it is in `.env`.